**"Security Center is off" and no button to turn it on**

*The Security posture page in claude.ai shows me "Security Center is off" with no results, and there's nothing to click. My colleague sees a button. Why don't I?*

Someone turned the page off, and in that state everyone who can see it gets that message and no results. What else appears depends on your access. Owners, Primary owners, and members whose custom role has **Owner access** get a **Turn on** button, so your colleague is one of those.

If your access comes only from the **Security posture** row (**Can view** or **Can manage**), you get a notice to ask an organization owner in place of the button. Despite the notice's wording, a Primary owner or a member with **Owner access** can turn it on too.